Error categories such as authentication, invalid request, billing, gateway timeout, not found, overloaded, permission and rate limit each have a pair of types in the Anthropic Python SDK, for example `NotFoundError` with `NotFoundErrorObject`, or `BillingError` with `BillingErrorObject`. General types sit beside them: `APIErrorObject`, `ErrorDetails`, `ErrorObject`, `ErrorResponse` and `ErrorType`. All of these are shared types, and the module that exports them is `anthropic.types`.

```python
from anthropic.types import ErrorObject, ErrorType, NotFoundError, NotFoundErrorObject
```